A second-hand furniture marketplace gets pictures from two places. Partner shops host product photos at web addresses, while staff keep scans of damage reports as files on disk. The developer wonders whether both need one common pipeline before Claude can look at them.

They do not. In the Claude API TypeScript SDK, an image content block accepts either of two `source` types. With `type: "url"`, the block points to an image reachable at a URL. With `type: "base64"`, the encoded image data is embedded in the request itself, which suits a local file.

```typescript
import fs from "fs";

const hosted = {
  type: "image",
  source: { type: "url", url: "https://example.com/sofa.png" },
};

const scanned = {
  type: "image",
  source: {
    type: "base64",
    media_type: "image/png",
    data: fs.readFileSync("report.png").toString("base64"),
  },
};
```

Either shape goes into a user message's `content` array on `client.messages.create`.